A small backend team at an online bookstore keeps a long list of reported weaknesses in its code. Tomás, the developer who triages them, finds that knowing about a flaw is only half the job, since someone still has to work out how to repair it. He wants a scanner that suggests the repair too.

Claude Security, which Anthropic released in public beta for Claude Enterprise on April 30, 2026, covers both steps. It scans codebases for vulnerabilities and drafts targeted patches for what it finds. Each finding therefore reaches the team together with a proposed fix. The patch is a draft for review, so Tomás and his colleagues would read the finding, examine the suggested change and decide what to do with it.